**The work item's secret: one sandbox, no logs**

The work item's secret is the credential Anthropic issues for one session in self-hosted Claude Managed Agents (beta), usually delivered to the worker as `ANTHROPIC_WORK_SECRET`. Two rules govern it. It goes into the sandbox that serves its session and into no other, and it is never written to a log. Both rules sit under a wider one, which is to limit what enters the sandbox, because commands the agent runs can read the worker's environment variables.